**Q: How does lead-triage pick call times? And without Calendar?**

A: The lead-triage skill, from Anthropic's small-business plugin, starts by asking the owner, *"Propose call slots for any of these?"* If the owner accepts, Claude checks Calendar for open 30-minute windows in the next two business days, avoiding slots with existing events within ±15 minutes. It proposes two options per lead. The skill tells Claude never to create calendar events without explicit owner approval.

When Calendar is unavailable, Claude is instructed to ask the owner for two or three windows they can offer and to use those rather than inventing times.